**Handling `event_start` and `event_delta` in the Python SDK**

`event_start` announces an upcoming event on a Claude Managed Agents (beta) stream, and `event_delta` extends it with text. For the first, call `accumulate_managed_agents_event` with `None` and store the result under `event.event.id`. For the second, pass the existing snapshot looked up by `event.event_id`. Store only results that are not `None`; `previews` is a dictionary keyed by event ID.

```python
match event.type:
    case "event_start":
        snapshot = accumulate_managed_agents_event(None, event)
        if snapshot is not None:
            previews[event.event.id] = snapshot
    case "event_delta":
        preview = accumulate_managed_agents_event(
            previews.get(event.event_id), event
        )
        if preview is not None:
            previews[event.event_id] = preview
            text = "".join(block.text for block in preview.content)
```